**Worked example: matching return requests to the Redo plugin's components**

Suppose a merchant runs a Redo store and wants to handle returns from Claude. The Claude marketplace lists a plugin named Redo for this, and its listing says that it is for managing returns, analytics and the rest of a Redo store from Claude. The plugin includes a Redo connector that connects to mcp.getredo.com, along with the skills redo-analytics and redo-process-return. A skill here comes with a "Use when" description that says which merchant requests it is intended for.

The merchant makes four requests during a day.

1. *"Approve this return."* Approving is one of the actions that redo-process-return is described as being for. The skill's coverage includes finding the return and confirming each item.
2. *"Refund this other return and restock it."* Both refunding and restocking are named in the same skill's description.
3. *"Why can't this return be processed?"* The description of redo-process-return includes this case explicitly, alongside the actions.
4. *"Reopen that return."* Reopening is on the list as well, as is closing.

The remaining two actions named for redo-process-return are accepting and rejecting a return, which brings the set to seven: accept, reject, refund, restock, approve, close and reopen. All four of the merchant's requests concern a particular return, so all four match redo-process-return. A request for numbers about the store would match redo-analytics, the plugin's other skill.